Query comprehension accuracy and response relevance are two task metrics for a Claude customer support agent. Query comprehension accuracy captures how accurately Claude interprets customer inquiries across topics. It is measured by reviewing a sample of conversations and judging whether Claude read the customer's intent, the critical next steps and the shape of a successful resolution correctly. The goal is 95 percent or higher. Response relevance rates how well each reply addresses the specific question or issue raised. Its goal is 90 percent or above, and LLM-based grading lets the rating scale.